Hedged requests and client retries share a trait: both put the same Claude API call on the wire a second time. That trait makes them a problem for conversations that use the `thread` field. The field turns on a message thread, under which continuing calls upload just what is new, and sending a call twice clashes with it. An application that hedges or retries needs that behavior reviewed before threads are added.